The currency and locale rule of Anthropic's Small Business plugin treats `0.50`, `25` and `200` as the plugin's rounding and attention cut-offs. Skills write them as numbers in the stored currency, meaning whatever the business invoices in, and not as USD figures. The rule describes them as judgment lines, not legal ones, and for that reason says they do not need converting from one currency to another.